SigV4, short for AWS Signature Version 4, is the enterprise-native authentication path on Claude Platform on AWS. Signing requests this way integrates with the AWS IAM policies, roles and auditing that an organization already has, so it fits when Claude access should be part of that setup. The alternative is an API key, which can stand in for SigV4 on simpler integration paths: local development and scripts.